**Getting session labels to the `spawn-runner` hook**

Labels for a session can be passed to the `spawn-runner` hook of a Claude Code self-hosted runner through two options that arrived in version 2.1.328 (November 19, 2026). A session is labeled with a `key=value` pair given to `--metadata` on `claude --environment`. On the orchestrator side, `claude self-hosted-runner orchestrator` hands the chosen labels to the hook through `--hook-label`.